An organization running Claude Desktop in a third-party (Desktop 3P) deployment may want to know who uses the app most, how many tokens each person consumes, and roughly what that costs. It may also want a record of what its administrators changed. Both needs are met in the Enterprise Admin Console. Per-user sessions, tokens, and estimated cost come from its usage analytics feature, which has to be switched on first, and administrator changes can be kept in an audit record.